Crossword Puzzle Maker, Pagespool's plugin in the Claude marketplace for printable crosswords, includes two components. The first is "Pagespool for genxword", which connects to api.pagespool.com. The second is named "crossword-puzzle-maker" and is described as being for use when someone wants a crossword puzzle to print. Both are shown on the plugin's listing under the heading "What's included".